Editing, sharing, and deleting follow the same rules whether a Claude skill was written by hand or built from a screen demonstration. Someone who wants to adjust a workflow that Claude drafted from their video can find it in the skills list once it has been saved. No special handling applies to these recorded skills, which are created in Cowork in Claude for Mac by users on Pro, Max, Ultra, or Team plans.